**What happens after `workflow_run.status_ended`?**

*Is that the last thing I'll see for a run in Managed Agents, or does the agent react to it?*

Normally the agent reacts. In Claude Managed Agents (beta), once a dynamic workflow run emits `workflow_run.status_ended`, the server sends the agent an ending notice, which tells it that the run is over, and the agent takes a turn on it. This happens after each run. You won't see the notice, because it is not an event on any stream, but the events of the agent's turn do show up.

The exception is a run that ended because the session was archived or terminated. Such a run produces no notice and no agent turn, and `session.status_terminated` follows instead.